**`ui.fault` and the extra render in a Claude Code mod**

`ui.fault` is an event that a Claude Code mod can handle when a `Client` in one of its render sites fails. A render site is a place where the mod draws, such as a pane or the band above the prompt. If the mod handles the event, Claude Code waits for the `ui.fault` hooks to return and then runs the `ui.render` hook once more. On that run, the `ui.render` hook can return a drawing that omits the failed `Client`.